Coverage by a linked cloud account means that a Claude platform inside that AWS account, Google Cloud project, or Azure subscription falls within the link to your Anthropic organization. It does not mean that any program has been granted. Each Anthropic program still requires its own approval for your organization, and a link can't make a program work on a platform that doesn't offer it. Programs that you're already approved for can apply once the account is linked, so link only accounts that should have them.